**New to this. What's the least code I need to get old tool results cleared automatically in Python?**

Name the strategy and leave the rest out. Tool result clearing belongs to the Claude API's context editing beta, and its strategy type is `clear_tool_uses_20250919`. An edit containing only `type` is valid, and every other option takes its default value. With the Python SDK, call `client.beta.messages.create`, pass the beta name in `betas`, and put the edit in `context_management`:

```python
response = client.beta.messages.create(
    model="claude-opus-5-6",
    max_tokens=4096,
    messages=[{"role": "user", "content": "Search for recent developments in AI"}],
    tools=[{"type": "web_search_20250305", "name": "web_search"}],
    betas=["context-management-2025-06-27"],
    context_management={"edits": [{"type": "clear_tool_uses_20250919"}]},
)
```